A computer science student has just cloned his first open-source project and is looking at a folder full of files. He wants everything installed and a working build before he edits anything.

The project is anthropics/anthropic-cli, the GitHub repository for `ant`, the official command-line interface for the Claude Platform. Its CONTRIBUTING.md file sets up the development environment with two scripts, run in this order:

```sh
$ ./scripts/bootstrap
$ ./scripts/lint
```

He runs `./scripts/bootstrap` first and `./scripts/lint` second. The guide says that this sequence installs all the required dependencies and builds the CLI. Once both scripts finish, the student has the repository set up for development and can begin on his change.